# Worked example: previewing `Text` styles in a Claude Code mod

Suppose you have a Claude Code mod named `gallery` whose `/gallery` command opens a pane with the `id` `gallery`, and you want to compare text styles. The samples in Claude Code's interface gallery for mods are snippets, each covering one element and whatever is nested inside it. A snippet is not a whole mod, so it goes after the `return` keyword of the mod's `ui.render` handler in `register.js`:

```javascript
on('ui.render', { component: 'Pane' }, async ($, e, next) => {
  if (e.requestId !== 'gallery') return next(e)
  const { Box, Text } = $.ui.resolve(e)
  return Box({
    flexDirection: 'column',
    children: [
      Text({ children: ['Plain text'] }),
      Text({ bold: true, children: ['bold'] }),
      Text({ italic: true, children: ['italic'] }),
      Text({ underline: true, children: ['underline'] }),
      Text({ strikethrough: true, children: ['strikethrough'] }),
      Text({ dimColor: true, children: ['dimColor'] }),
      Text({ inverse: true, children: ['inverse'] }),
      Text({ color: 'red', children: ["color: 'red'"] }),
      Text({ backgroundColor: 'blue', children: ["backgroundColor: 'blue'"] }),
    ],
  })
})
```

The handler hands panes with a different `requestId` to `next(e)` and takes its elements from `$.ui.resolve(e)`. Save the file and run `/gallery` again.

The pane shows nine lines: plain text and eight styles. They stack one per line because they are children of a `Box` whose `flexDirection` is `'column'`. Each `Text` draws the string in its `children` with the style its props request.

Two lines deserve a closer look. The `dimColor` line appears in gray. The blue from `backgroundColor` extends only as wide as the text itself and does not fill the rest of the row.